**Design note: a responsive assistant on Claude Managed Agents with authenticated MCP tools**

*Goal.* Our assistant runs on the Claude Managed Agents beta through the Python SDK. Users send follow-up messages while the agent's tools are busy, and some of those tools are MCP tools that require authentication. Both needs are addressed in the request that creates the session, which is the agent instance running within our environment.

*Responsiveness.* We will use async tools, a feature that lets the agent carry on with its work and answer messages while tool calls are in progress. It is switched on at session creation by giving `async_tools` the value `{"type": "enabled"}`.

*Authentication.* OAuth credentials live in a vault, and the session refers to it through `vault_ids`, which takes a list of vault IDs. The basic form is `client.beta.sessions.create(agent=agent.id, environment_id=environment.id, vault_ids=[vault.id])`. Our request adds the async setting:

```python
session = client.beta.sessions.create(
    agent=agent.id,
    environment_id=environment.id,
    vault_ids=[vault.id],
    async_tools={"type": "enabled"},
)
```

*Consequences for our code.* The two settings pull our workload in opposite directions. With the vault, Anthropic manages token refresh, so we write no refresh logic for those credentials. With async tools, the way a client answers tool calls changes, so our tool-handling code has to be reviewed against the async behavior before the setting ships.